Using a cloud platform integration or the client-side MCP helpers from Java takes two dependencies instead of one. The Anthropic Java SDK ships those features in separate packages, called add-on artifacts. The project keeps `anthropic-java`, the source of `AnthropicOkHttpClient`, and declares the add-on beside it. Versions have to match: a project on `anthropic-java` 3.27.0 takes 3.27.0 of the add-on too, and an upgrade changes both numbers together.